**How do I reclaim one session's disk in self-hosted Claude Managed Agents on Kubernetes, and how fast does it go?**

Wait for the session's turn to end, then archive the session. The dispatcher, the component that gives each session its sandbox pod, usually deletes the `/workspace` volume within about 5 minutes.

Two other events free it. When an error ends a session, the timing is the same, usually about 5 minutes. Deleting a session is slower, usually within 20 minutes.

If volumes aren't disappearing, look at the dispatcher's connection. It frees none while your server is unreachable, and none while the server refuses its environment key.